Writing up the repair plan for a car rental firm's fleet tools, a team lead has to decide where "retire the previous issuer" goes in the checklist, and how the admin will know which entry to retire.

It belongs in the last step. When a Claude Enterprise MCP tunnel switches to a certificate authority (CA) that setup added, the old CA is revoked only once the tool call test passes. The method is the "Revoke an unused certificate" procedure: list the CA fingerprint of every install of the tunnel, including stopped ones, add any old CA that a proxy might still serve, and have an Owner compare that list with the unrevoked CAs under **Certificates**. The old CA is the one missing from the list.

Requests fail immediately on any install still using a revoked CA. For research preview tunnels, this applies on release 3.0.0 or later.